A data analyst named Tomás has a valid Anthropic API key and is sure that he pasted it somewhere, yet the agent in Anthropic's Agent SDK workshop (anthropics/agent-sdk-workshop) stops with "ANTHROPIC_API_KEY is not set".

The message means that the agent can't find the key. The workshop reads it from a file called `.env`, and the likeliest cause is that this file was never created. Tomás creates it from the template and then edits the copy:

```bash
cp .env.example .env
```

If `.env` already exists, the next suspect is that he typed the key into `.env.example`, which is only a template. After that comes location: `.env` loads from the repo root, so the agents won't find it if it has been moved elsewhere. Running `./workshop check` verifies the result.